Ruben's deployment script updates the default Claude Code settings for an insurance software team. When it fails, the log says only "request failed: 400", and Ruben ends up guessing at the cause.

The Claude API endpoint he calls, `POST /v1/organizations/claude_code/managed_settings/rbac_group_default`, gives a more specific reason in the response body. Its own error codes appear as the value of `error.details.error_code`. Since five different codes share HTTP status 400, among them `cmek_key_disabled` and `request_body_timeout`, the status alone cannot tell them apart. Ruben should log that field next to the status.

His handler also needs a fallback, because the endpoint can return the general Claude API HTTP errors too, in addition to its specific codes.

The endpoint is part of the Claude Code Managed Settings API, in beta for Claude Enterprise organizations only. It takes an organization-level Admin API key with the `write:claude_code_managed_settings` scope and requires `anthropic-beta: ce-claude-code-managed-settings-2026-10-06`.